Location, shot size, subjects and activities are examples of the fields that can appear in a shot list created through Claude. A user sorting a body of footage can ask for such a list and can also have relevant footage found across their library. "Organize footage" is the name that the VideoDB connector's Claude marketplace listing gives to this capability.